`container` appears in two places when you use the code execution tool on the Claude API. In a response where Claude ran code, it is a top-level object with the sandbox container's `id` and its `expires_at` timestamp. In a request, it is a top-level parameter that accepts that ID and keeps the work in the same container. An expired container can't be reused; referencing it returns an error.